Watching a Claude Managed Agents session in the Claude Console's session viewer can start from the command line: the `--web` flag serves that viewer locally and opens the session in it. Without the flag, the terminal itself attaches, showing the session live, taking your messages, and letting you allow or deny tool calls pending approval. Both modes belong to a command that `ant` CLI 1.32.0 introduced on September 10, 2026, `ant beta:sessions connect`.